**Keeping tools defined while blocking, allowing or demanding their use**

A Claude Messages API request that lists tools can treat them in four ways. To prevent any call, choose `none`. To let Claude decide, choose `auto`, which also applies when you set nothing. To demand a call to any one of the provided tools, choose `any`, and to demand a call to a tool that you name, choose `tool`. The last two force a call and produce a 400 error on models without forced calls, Claude Sonnet 5.6 among them. All four are types of the `tool_choice` parameter.

```json
{
  "tool_choice": { "type": "none" }
}
```